**Installing, inspecting, or turning off a plugin in Claude Desktop (Claude for Government)**

Suppose you want to see which skills a plugin contains, disable one you do not need, or add another that your organization makes available. In Claude Desktop for Claude for Government, each of those jobs starts on the Plugins page. Select a plugin from the installed list to view its skills and turn it on or off, or browse your organization's offerings on that page and install from there.